Ten beta testers filled the list quickly, and now a community choir's rehearsal app has sixty more singers waiting. Swapping email addresses in and out every week is the developer's current workaround.

The test-user list in Sign in with Claude (a beta service) holds up to 10 people and is meant for the testing stage. To admit any Claude user, he publishes the OAuth app from the Claude Console once sign-in is tested, which sends it to Anthropic for review.

Four cases follow a different path. An app that also offers Linked billing follows the Linked billing publishing steps. An app limited to the organization's members needs no review. If Anthropic invoices the organization, the app is live as soon as it's published. If the default workspace is in the EU, the Console can't send a review, and he contacts Anthropic support.